**Q: If I step in on a turn in the C# SDK, will my tool end up running twice, once by me and once by the runner?**

It runs only when you run it. In the beta C# tool runner for the Claude API, calling `PushMessages()` or `SetParams()` inside the loop marks the state as modified. The runner then skips its automatic append and does not execute that turn's tool calls. Execute the tool in your own code, passing the tool-use block from the response:

```csharp
var toolResult = new BetaToolResultBlockParam(toolUseBlock.ID)
{
    Content = await getWeatherTool.ExecuteAsync(toolUseBlock, default),
};
```

Afterward, push both the assistant message and the tool result. Without them, the conversation makes no forward progress. Take over only when the stop reason is `tool_use`.